Marta, a paralegal at a publishing house, has one agreement saved as a Word file, another sitting in the team's SharePoint, and a third that arrived as plain text in an email. She wonders whether she has to convert them all into one format first.

She does not. The review-contract skill of the Legal Productivity Plugin in Anthropic's anthropics/knowledge-work-plugins repository is invoked like this:

```
/review-contract <contract file or URL>
```

It accepts a file upload (PDF, DOCX or another document format), a URL pointing to a CLM, cloud storage such as Box, Egnyte or SharePoint, or another document system, and text pasted directly into the conversation. Each of Marta's three contracts fits one of these routes. If she runs the command without supplying any contract, the skill tells Claude to prompt her for one.